**Q: Do the live demos in Anthropic's "Scheduled tasks" webinar with Andela use someone's real inbox?**

They don't. Anthropic's page for the webinar states, "All demo data is fictional." The session, scheduled for Dec 22, 2026, is about having Claude run recurring work on a schedule, and it lists three live demos to show what that looks like on real work. The first is a weekly digest. The second is an inbox watch that flags urgent requests. The third is a morning brief that learns from the user's replies. Each of the three runs on fictional data.